If you leave a large Claude Code session untouched, you may come back to find that it continues from a summary. This can happen when the session holds roughly 200K tokens or more and is on the one-hour prompt cache, which subscriptions get and which discounts re-reading old context until it expires. Under those conditions Claude Code can compact the idle session. When none of the earlier conversation matters anymore, starting a new session remains the less expensive choice.